**My process runs for days, and spiffe-helper keeps rewriting the token file. I figured the Anthropic SDK loads it once at startup, so should I recreate the client on a timer?**

There is no need to. The Anthropic SDK does not rely on a single read at startup. When `ANTHROPIC_IDENTITY_TOKEN_FILE` points at the file that spiffe-helper writes, such as `/var/run/secrets/anthropic.com/token`, the SDK reads it on every token exchange. Each exchange therefore uses the most recently rotated JWT-SVID, the SPIFFE identity token that proves who the workload is.

The exchange returns an Anthropic access token for the Claude API, and the SDK refreshes that token automatically before it expires. spiffe-helper keeps the file fresh, and the SDK handles the access token.